**C2PA Content Credentials on the Claude API**

C2PA Content Credentials were announced on September 1, 2026 for media files that Claude creates. They apply to supported image, video, and audio files produced through the code execution tool, and they are present when you retrieve those files through the Files API on the Claude API. The marking asks nothing of the developer: requests and response handling remain the same.